`max_retries=0` in the Anthropic Python SDK turns off more than rate limit retries. It is used so a Claude fast mode request fails immediately and can fall back to standard speed, but it also disables retries for other transient errors, such as overloaded and internal server errors. The calling code should resend after those errors itself:

```python
client = anthropic.Anthropic()


def send(max_attempts=3, **params):
    try:
        return client.with_options(max_retries=0).messages.create(**params)
    except anthropic.APIStatusError as error:
        if error.status_code >= 500 and max_attempts > 1:
            return send(max_attempts=max_attempts - 1, **params)
        raise
```